Consider a public chat front end that passes each visitor's message straight into a Claude Managed Agents (beta) session. If the agent's tools use the `auto` policy, the server reads the visitor's words as your own intent, and those words can tip a call from denied to allowed. The cause is the channel: everything posted in `user.message` events counts, relayed text included. Any tool that the visitor should not trigger unreviewed belongs under `always_ask`.